While blocking findings from a previous review remain open, a follow-up review does not begin by saying LGTM. That behavior dates from version 2.1.305 of Claude Code, Anthropic's agentic coding tool, and is tied to those earlier findings still being unresolved. The feature it applies to is the re-review in Code Review.